**Q: Body text color for pitch decks under Anthropic's pitch-deck skill? And where can brand colors go?**

The pitch-deck skill, in the Pitch Agent plugin of Anthropic's financial-services repository, tells Claude to give body content production formatting, the look of a finished slide. That typically means dark text, `#000000` or `#333333`, on a white or light background. Brand colors may be used in headers and accent areas. The skill also names a warning sign: if body areas, as opposed to headers, show light or white text on bright colored backgrounds, the formatting of the template's placeholder boxes was inherited instead of being replaced.